A program that follows predefined logic behaves differently from a system that runs operations over many steps with some degree of autonomy. The first describes traditional software, and the second describes agentic AI systems, whose level of autonomy varies. Existing security models were not designed for the capabilities that this second kind of system brings, according to "Zero Trust for AI Agents," a guide published by Anthropic.